**How should I tag the egress gateway image in our upgrade pipeline?**

*Automating upgrades for self-hosted Claude Managed Agents on Kubernetes. We run the egress gateway. Own version scheme for that image, or match something?*

Match the release. Build the egress gateway's image and push it with the same tag that the new release's other images carry. An independent version scheme for the gateway doesn't fit that requirement.

Put the build and push in the pipeline as a permanent stage, because using the egress gateway on Kubernetes adds this step to every upgrade of self-hosted Claude Managed Agents. As with other special upgrade work, do it while the old release is still running.